Halfway through writing a signed curl command, a freelance integrator named Oke stops at the last field. He has `aws:amz:` and his region typed in, and he is guessing at the word that should follow. His client wants a Claude agent started from their AWS account.

That last field is the service name for SigV4, the AWS request signing scheme. For Create Session requests on Claude Platform on AWS, the service name is `aws-external-anthropic`. Create Session is the beta Claude Managed Agents endpoint, POST `/v1/sessions`. The complete curl provider string is:

```bash
--aws-sigv4 "aws:amz:$AWS_REGION:aws-external-anthropic"
```

The same text begins the hostname, `aws-external-anthropic.$AWS_REGION.api.aws`, which gives Oke an easy check: the service name and the region variable appear in both the URL and the provider string. He pairs the option with `--user "$AWS_ACCESS_KEY_ID:$AWS_SECRET_ACCESS_KEY"` so that curl has keys to sign with.